An IT helpdesk agent at a logistics company has grown a long list of abilities: resetting passwords, ordering laptops, checking printer queues, booking rooms and dozens more. A typical ticket needs only one or two of them. The developer has written a keyword router that guesses which tool definitions to attach before calling the Claude API, and it breaks whenever someone phrases a request unexpectedly.

Claude Platform has a feature aimed at this problem, the tool search tool. With it, Claude discovers tools and loads them on demand, at the point where a task calls for them. For a ticket reading "I'm locked out of my account," the idea is that Claude looks for the relevant tool itself, without the keyword router deciding in advance.

The name can mislead. Tool search finds tools for Claude to use, while the separate web search tool searches the web and cites results.